A quarterly report on Claude spend can't be fetched whole, since one request to the beta Usage and Cost Analytics API covers no more than 31 days. One call per calendar month fits that cap. Minute-level data is tighter still, with 24 hours as the longest span for `1m` buckets. Each call names its beginning, and any call that asks for time buckets through `time_bucket_width` must name its end too. Those two values go in `starting_at`, which is always required, and `ending_at`.